An IT lead at a regional hospital supplier, Amara, is writing a runbook for the identities that her nightly jobs use. It has to show colleagues how to make one, find it, change it and retire it.

In the Claude API's beta Organization endpoints these are service accounts, and five calls handle them:

```
POST /v1/organizations/service_accounts
GET  /v1/organizations/service_accounts
GET  /v1/organizations/service_accounts/{service_account_id}
POST /v1/organizations/service_accounts/{service_account_id}
POST /v1/organizations/service_accounts/{service_account_id}/archive
```

In order, they create a service account, list the service accounts, retrieve one, update one and archive one. Updating is a `POST` to the same path that `GET` reads, and retiring an account is a `POST` to its `/archive` path.

Amara puts the credential rule at the top of the runbook: all five need an OAuth access token with the `org:admin` scope, from `ant auth login --scope org:admin` or a workload identity federation rule, and Admin API keys are not accepted.